Error codes 429 and 529 can both come back from the API while it compiles a JSON output schema for a Claude Opus 5.6 request. A JSON output schema is the schema that a structured outputs request supplies for the response. Clients should retry both errors, so code migrating to Claude Opus 5.6 needs its retry logic to cover the two codes.